An engineering consultancy supplies its own encryption key for its Claude Enterprise organization. One morning its plugin publishing job starts failing with `400`, although the uploaded files are built the same way as yesterday.

The Plugins API names the cause in `error.details.error_code`. Both `cmek_key_disabled` and `cmek_key_network_blocked` come with status `400`, and both mean the organization's customer-managed encryption key (CMEK) is unavailable.

A version's files are encrypted with that key, so archive downloads, plugin creates, version creates, and served-version changes return these codes while the key is out of reach. Reads and lists normally still succeed, with `display_name`, `description`, `manifest_version`, `release_notes`, and `components` returned as `null`. The job should report these two codes as a key problem. Restoring the key clears the errors.